Nobody touched the code of a radio station's playlist-notes generator, yet all its pods on a self-managed Kubernetes cluster now fail to authenticate to the Claude API. Months ago, an engineer pasted the cluster's keys into the Claude Console because the cluster is unreachable from the internet.

That setup is Workload Identity Federation (WIF) with a federation issuer in `inline` JWKS mode, where Anthropic validates token signatures against the pasted keys. A JWKS key mismatch is the most common Kubernetes-side cause of a failed exchange. When the cluster rotates its service account signing key, which is rare and typically happens only during upgrades, exchanges fail with a signature error until the new keys are pushed.

Refetch the keys from inside the cluster:

```bash
kubectl get --raw /openid/v1/jwks
```

Then update the issuer with the contents of the returned `keys` array, without the surrounding `{"keys": [...]}` wrapper.